To try out continuation for cut-off answers, a developer at a greeting-card company asks Claude for a brief birthday verse and keeps the output limit tiny so that the response stops early. The reply comes back with no token to continue from, and the developer suspects a broken setup.

The setup may be fine. Resumable Messages, the beta Claude API feature enabled with the `resumption-2026-10-08` header and `"resumption": {"type": "enabled"}`, is intended for long responses. A short response might not get a resumption token, the value that a later request sends to continue a paused turn.

A more realistic test uses a long task, such as a 20,000-word guide on `claude-opus-5-6` with `max_tokens` set to 32768. Production code should also look at `stop_details` and avoid assuming that every stopped response includes a token.